Can the product-by-product breakdown on the Security posture page be recreated from API data? It cannot. The response of the Compliance API's `GET /v1/compliance/organizations/{organization_id}/security_posture` lacks what is needed to reconstruct those groups, because the page does not derive them from sections alone. A breakdown is still available from the response, with rows unlike the page's, by tallying controls on the single grouping field that the entries have: `section`.